**Since we pinned a PAC script in Claude Desktop on 3P, some people can't sign in to the Microsoft 365 connector, and Claude can't open certain files for others. Where should I look?**

Check where the PAC (proxy auto-configuration) script in `egressProxyPacUrl` sends the local Microsoft 365 connector's hosts. If one goes to a proxy that blocks the host or requires a sign-in, the connector's requests to that host can fail, which produces both symptoms.

There are two fixes. Allow the host at the proxy without a sign-in. Alternatively, if your firewall allows direct connections to Microsoft, have the script return `DIRECT` for that host and for the Microsoft Graph host, then restart Claude Desktop. Pinning a script applies to Claude Desktop 1.44121.1 or later.